**Pre-launch checklist for a Linked billing back end**

Work through these items before your app manages real customers. Linked billing is part of Claude Platform OAuth, a Beta Service, so endpoints, parameters and behavior can change. The unlink call should look like this, with the operator service account's access token in `ANTHROPIC_AUTH_TOKEN`:

```bash
curl https://api.anthropic.com/v1/user_profiles/uprof_01HV9Z/unlink \
  -H "authorization: Bearer $ANTHROPIC_AUTH_TOKEN" \
  -H "anthropic-version: 2026-10-21" \
  -H "anthropic-beta: user-profiles-search-2026-08-30" \
  -H "content-type: application/json" \
  -d '{"oauth_app_id": "clid_01ABcDeFgHiJkLmNoPqRsTuV"}'
```

- [ ] **The body names the app by client ID.** Dropping `oauth_app_id` from the unlink request returns `400`. A value that isn't shaped like a client ID returns `400` here and on the status check, `GET /v1/user_profiles/{id}`.
- [ ] **The beta header reaches the API on both calls.** Without it, the unlink endpoint returns `404` and the status check returns `400`.
- [ ] **A `404` isn't automatically logged as a missing customer.** Both calls use it for a user profile that doesn't exist, but on the unlink endpoint it can instead point to the header.
- [ ] **Status parsing has a fallback.** If `connection_status` is `null`, or its `type` is unfamiliar, record the status as unknown.
- [ ] **Revocation reasons have a fallback.** Map any `last_revoked_reason.type` that your code doesn't recognize to `other`.
- [ ] **The operator service account has no `org:admin` scope.** Nobody should add it to let that account read the Usage and Cost Analytics API, because the scope extends to the entire Admin API. Usage reporting gets a different Admin API credential, such as an Admin API key.